**Q: Our team has its own way of writing and following runbooks, and I doubt a generic agent would know it. How does the agent in Anthropic's "Cooking with Claude" SRE webinar pick up that kind of thing?**

Through a Skill. In "Cooking with Claude: Building an SRE Incident Response Agent," a Skill is uploaded and then attached to the Claude Managed Agent, and its job is to teach the agent the team's runbook conventions. A runbook is the set of procedures a team follows when responding to an operational problem. Uploading a Skill and attaching it to a Claude Managed Agent is the first item on the webinar's list of things viewers will learn, and the presenter is Gagan Bhat of Anthropic's Applied AI team.